# Worked example: which thinking omissions survive on the Claude API

The Claude API's preserved-thinking check validates each `thinking` block that a client replays. Consider this history, where T marks a thinking block and every turn is complete:

```text
assistant turn 1: T1, text
assistant turn 2: T2, T3, text
assistant turn 3: T4, text
assistant turn 4: T5, text
```

**Case A: omit T1.** The oldest block goes first, and T2 through T5 remain a continuous stretch of the original order. They stay valid, and only T1's reasoning is lost. Omitting T5, or all five blocks, is equally permitted.

**Case B: omit T1 and T2, keep T3.** This resembles a cut from the start, but T2 and T3 sit side by side with nothing between them, so the API checks them jointly. The cut should either stop after T1 or include both T2 and T3.

**Case C: omit T4 only.** A hole in the middle invalidates everything later, which here means T5.

**Case D: omit T1, continue, then restore it.** Suppose T6 and T7 were produced while T1 was absent. Sending T1 again invalidates T6 and T7.

**Case E: a turn with a `fallback` block.** A later response has this shape:

```text
assistant turn 5: thinking, tool_use (client-side), fallback, text
```

From the first time it is sent back, the turn becomes `fallback, text`. The `thinking` and client-side `tool_use` blocks ahead of the final `fallback` block are left out, as `redacted_thinking` and unpaired `server_tool_use` blocks in that position would be. The `fallback` block stays where it appeared. The Refusals and fallback page asks for this omission, and it does not break the check.